**I've worked in onboarding for years and I care about traceability. My understanding is that the kyc-rules skill in Claude's KYC Screener plugin cites the rule behind each result. Correct?**

Yes. According to the KYC Screener listing on the Claude marketplace, kyc-rules lists every rule outcome with the rule cited. The skill applies the firm's KYC/AML (know your customer and anti-money laundering) rules grid to a parsed onboarding record. Besides the rule-by-rule outcomes, it assigns a risk rating and flags whatever is missing or escalation-worthy. Order matters: kyc-rules is meant to be used after kyc-doc-parse, the skill that parses the onboarding packet into structured KYC fields.